The finance manager of a small software consultancy sees Claude charges on a different card than she expected. Several people handle billing, and nobody remembers changing anything.

An administrator can look in the Claude Compliance API activity feed, `GET /v1/compliance/activities`, which includes billing-related activity types:

- `payment_method_updated`: the organization's default payment method was updated.
- `payment_method_removed`: a saved payment method was removed from the organization.
- `platform_billing_upgraded_to_prepaid`: the organization's API billing was upgraded to the prepaid plan.
- `platform_cost_report_viewed`: the cost report was viewed.

A change of default payment method is the first thing to check, using the `activity_types[]` filter:

```http
GET /v1/compliance/activities?activity_types[]=payment_method_updated
```

That filter can't be sent along with `exclude_activity_types[]`.